Comparing prompts fairly depends on giving all of them identical inputs and scoring them the same way. One Claude classification evaluation does this by reusing the same 68 examples for each configuration and by checking every prediction automatically against the correct (ground truth) label, recording a pass or a fail without manual review. That setup is the Promptfoo evaluation in the Claude Cookbook's "Classification with Claude" guide; Promptfoo is an open-source toolkit for testing prompts across configurations.